The office manager of a small consultancy has time to link only one service before a colleague starts gathering brand materials, and she asks which one reaches the most. For Tribe AI's Brand Voice plugin for Claude Cowork, the README recommends Notion. It calls the Notion MCP connector, at `https://mcp.notion.com/mcp`, the "discovery backbone" because it federates: it reaches through Notion into other services connected to it, namely Google Drive, SharePoint, OneDrive, Slack and Jira. Notion has a second job in the plugin, which is storing the output guidelines. Since the quick start asks for at least one connected platform, she can connect Notion and then run `/brand-voice:discover-brand`.